Listing serial ports and talking to an M5Stack device's REPL work on a fresh clone without running pip, in the onboarding scripts behind Anthropic's cwc-makers plugin. The reason is a helper, `vendor_path.ensure_on_syspath()`, which each script importing `serial` runs first to put `scripts/vendor/` at the front of `sys.path`. A system-wide install makes no difference, because the bundled copy is found first. That copy is about 500 KB of pure Python, identical across macOS, Linux and Windows: pyserial 3.5, BSD-3-Clause, pinned and vendored by the m5-onboard skill.